**Q: When a run of Anthropic's market-researcher agent finishes, I always get a Word doc and a slide deck, right? Where do they end up?**

The Word document is the standard output, but the deck is conditional. In the `market-researcher` managed-agent template from the anthropics/financial-services repository, the `note-writer` worker produces a `.docx` file at this path:

```
./out/primer-<sector>.docx
```

Here `<sector>` is a placeholder for the sector being covered. A `.pptx` file is produced as well only if slides are requested. `note-writer` is the template's Write-holder, the tier with the `Read`, `Write` and `Edit` tools, and the research note is the last stage of a pipeline that runs through industry overview, competitive landscape, peer comps and ideas shortlist.